For the second time this month, Ingrid is typing out the same six instructions to Claude Code before shipping a new version of her library's booking system: bump the version, update the changelog, and so on. She wonders whether the routine is worth saving.

It is, and a Claude Code skill is the place for it. A skill is a folder with a `SKILL.md` file holding a name, a description that triggers it, and the procedure. The rule of thumb is that a multi-step instruction typed twice should become a skill. Any procedure that a team repeats fits this shape, including a release checklist like Ingrid's, a migration recipe, or a pre-PR check run before opening a pull request. She moves her six steps into `SKILL.md` and writes a description covering release work.